**How do I actually create a Managed Agents session from Rust, and what comes back?**

Call `create` on the beta sessions resource of the Claude API's Rust SDK and pass it a `SessionCreateParams`. Managed Agents methods sit under `client.beta()`, and they add their beta header themselves.

```rust
use anthropic::types::beta::sessions::SessionCreateParams;

let params = SessionCreateParams::builder()
    .agent(&agent_id)
    .environment_id(&environment_id)
    .build();
let session = client.beta().sessions().create(params).await?;
println!("{}", session.id);
```

The call is async and fallible, hence `.await?`. The session that it returns has an `id` field, which you use afterwards to send events, open the event stream and build the trace URL. If you use a cloud platform client, only `platforms::aws` and `platforms::google_cloud` have these methods.